**Q: I keep seeing "Hostinger Connector" in the Claude plugin marketplace. What is it, and which parts of my Hostinger account does it reach?**

Hostinger Connector is a plugin in the Claude plugin marketplace for deploying, managing and monitoring Hostinger services directly from Claude Code. Its listing names eight service areas: Websites, Domains & DNS, Ecommerce, Email, Email Marketing, WordPress, Subscriptions & Payments, and VPS. With it, you can ship sites and apps, handle domains and DNS, run WordPress and operate VPS servers while staying inside your coding environment. The work spans all three verbs in its description: putting things online, changing their settings afterwards, and watching how they run.